**After finishing the vault setup, how can I tell that my agent really reaches the MCP server under its own identity?**

Only a real session can tell you. Adding a `wag` credential (a workload authorization grant, in beta in Claude Managed Agents) to a vault never contacts the MCP server, so a successful create call proves nothing about the connection.

Start a session that references the vault and send a message that needs one of the server's tools. Confirm the tool call if it requires approval. Next, search the session's events for an `agent.mcp_tool_result` event that holds the tool's output. If the MCP server offers logs or a dashboard, check there too: the call should be listed under the agent you expect.